**Exit conditions for the stream loop once I've interrupted a Managed Agents session? TypeScript, please.**

There are two. Leave the loop on `session.status_terminated`, or on a `session.status_idle` event whose stop reason is anything other than `requires_action`:

```ts
for await (const event of stream) {
  if (event.type === 'session.status_terminated') break
  if (
    event.type === 'session.status_idle' &&
    event.stop_reason.type !== 'requires_action'
  ) break
}
```

An idle event with `stop_reason.type` equal to `requires_action` does not end the loop. It signals that the agent is waiting on a client-side event, such as a tool confirmation or a custom tool result. The draining is needed because `user.interrupt` lets the session run on to a safe boundary before it goes idle.